A structured output format for Claude Opus 5.6 belongs in `output_config.format`, which is written `output_config.format_` in Ruby, `outputConfig.format` in Java and PHP, and `OutputConfig.Format` in C# and Go. Code from Claude Opus 4.1 or Claude Opus 4.5 may still put that value in an older field of the request body. Without the beta header `structured-outputs-2025-11-13`, such a request gets a 400 error. The older, deprecated field is `output_format`.